**Q: Some actions by our Claude Opus 5.6 agent need a sign-off even if the user types "just do it." Once I write that in the system prompt, I'm fully covered, right?**

You're only partly covered. Stating the approval requirement as a rule in the system prompt is the correct first step: when an action needs approval even after the user says to go ahead, tell Claude Opus 5.6 so explicitly. This matters if you use Anthropic's sample text for reducing check-ins, which lets the model proceed on an informed user's go-ahead unless a rule requires the approval or the stakes are very high. A prompt is not a guarantee, though. For any rule that must hold every time, also enforce it in your application.